Users of a genealogy assistant on Claude Fable 5.2 chat for hours, and the developer refuses to pause them while history is condensed. He wants the summary written on the side and the most recent turns kept intact, reasoning included.

Done purely in client code, both techniques break preserved thinking, the Claude API check that a `thinking` block still matches everything sent before it. Keep-tail compaction (summarize old turns, retain recent ones) and background compaction (a second request writes the summary while the session continues, then it is swapped in) are tier 3, recurring causes.

The `compact-2026-09-04` beta, on-demand compaction, changes this. With the beta, keep-tail and background compaction become append-only, the form that keeps earlier thinking valid. Without it, he would have to send `drop_block` from the swap onward or strip thinking from the kept turns.